The `workspace_ids` and `applies_to_all_workspaces` fields of a Claude API federation rule (the beta `BetaFederationRule` object) enable the rule for workspaces and bring a membership requirement. The rule's target service account must be a member of the workspace to which the minted OAuth access token is scoped; it is implicitly a member of the default workspace. Rules that carry only the legacy `workspace_id` binding do not enforce this membership.